**"Start MCP Server" in Sketch**

"Start MCP Server" is the command in Sketch that launches the Sketch MCP server for use with Claude. The Sketch listing on the Claude marketplace gives three steps for getting there:

1. Make sure Sketch is running.
2. Open a document.
3. Press **S** to open the command bar, type "MCP", and select "Start MCP Server".

The server that starts is built in to the Sketch Mac app.